Finance at a language-translation bureau wants Claude spending to flow into its internal reporting system each night with nobody logging in. The administrator writing the job also wants it to pull details about the organization itself, so each report is labeled without a hand-typed entry.

Both pieces arrived on August 18, 2025. Anthropic released the Usage and Cost API that day, allowing administrators to programmatically monitor their organization's usage and cost data. It also added a new endpoint to the Admin API for retrieving organization information, described in the Organization Info Admin API reference. The nightly job maps onto the two releases directly: it gets usage and cost figures from the Usage and Cost API and gets the organization's information from the Admin API endpoint.